A product manager returning from leave asks her company's search assistant which API style the team chose, and the chat history says one thing while an email says another. The knowledge-synthesis skill, part of the enterprise-search plugin in Anthropic's knowledge-work-plugins GitHub repository, covers this case with one rule for Claude: "Always surface conflicts rather than silently picking one version." Its illustrative example lists each source with a date and then says where the newest ones point (`~~chat` is the plugin's placeholder for the connected chat source):

```
I found conflicting information about the API approach:
- The ~~chat discussion on Jan 10 suggested GraphQL
- But Sarah's email on Jan 15 confirmed REST
- The design doc (updated Jan 15) reflects REST

The most recent sources indicate REST was the final decision,
but the earlier ~~chat discussion explored GraphQL first.
```

She gets the likely outcome and also sees what the earlier discussion explored.